**Carrying a negotiated price to a different AWS offering**

A company that summarizes podcast transcripts at high volume negotiated a discount for its Claude usage on Amazon Bedrock. Its engineering manager is forecasting costs for a move to Claude Platform on AWS, the Anthropic-operated platform billed through AWS Marketplace. His spreadsheet copies the existing discount into the new column, on the reasoning that AWS sends the invoice either way.

AWS does remain the invoicing party, but the discount does not follow on its own. Negotiated discounts and AWS Marketplace private offers don't transfer automatically between Amazon Bedrock and Claude Platform on AWS.

Commercial terms for Claude Platform on AWS are set up by working with an Anthropic account representative. The manager should contact the representative to arrange terms for the new platform, and should base the forecast on what is agreed there rather than on the Bedrock rate.